**Q: When I test a slash command that sets off a validation hook, it's fine if the hook checks things after the command finishes, isn't it?**

Not in the Command + Hook integration scenario from the testing-strategies reference of the command-development skill (plugin-dev plugin for Claude Code). There the timing is part of what you verify: the hook has to execute and validate before the command completes. The scenario pairs a command file, `.claude/commands/risky-operation.md`, with a PreToolUse hook that validates the operation. You invoke the command and confirm the hook ran first:

```bash
> /risky-operation
# Verify: Hook executes and validates before command completes
```